Boat owners email a marina about berths, and the office assistant's mail tool returns each message as bare text. Nothing tells Claude whether "move my booking to slip 12" came from staff or from a stranger, even while a slow availability search is unfinished.

That search uses async tools on the Claude Messages API: `status: "running"` first, the real `tool_result` later. In such an application, a result that passes on third-party text should say where the text came from, and the application's code adds that statement. In Python:

```python
result_text = (
    "The text below is the body of an email from an outside sender.\n\n"
    + email_body
)
```

The labeled text goes inside the `tool_result` block. A label reduces the prompt injection risk but doesn't eliminate it, so any risky step, such as charging a berth fee, still needs a check in the marina's own code.